An advisor inherits a household whose file holds only a captured remark about the client's comfort with risk. She asks whether the portfolio can be measured against it. The drift-analysis template of the portfolio-rebalance-review skill in Anthropic's Claude for Financial Advisors plugin says no: a quoted stated tolerance captured by the meeting-intelligence tool or CRM is context only, with no within/outside computed from it.

That quoted tolerance is one of seven allowed labels for the reference, meaning what the household is measured against. The others are a dated IPS (investment policy statement), an assigned model, target bands the advisor supplied with no IPS on file, an advisor-selected illustrative model that is not a client IPS, a stated numeric tolerance, and "no stated reference on file". The Data Note sets the label, and every figure names its reference in exactly that form.